A conversation can begin at one effort level and continue at another on the Claude Messages API. The switch is made by adding a system-role entry to `messages` and setting `output_config.effort` on it. An entry that only sets effort and leaves `content` empty can come after a turn of any kind, provided that it is positioned behind all previously sent messages and has no content-carrying system message beside it. This capability is named per-message effort, and it is a beta feature.